**`/autofix-pr` error messages in Claude Code 2.1.273**

`/autofix-pr` gained two more specific messages in Claude Code 2.1.273 (September 15, 2026). When `gh pr view`, a command of GitHub's `gh` command-line tool, failed, `/autofix-pr` displayed gh's own error (sign-in, SAML, rate limit) rather than a generic exit-code line. And when GitHub webhook delivery couldn't be set up for the pull request (PR), it gave the reason, such as no linked GitHub account, where a generic warning had appeared before.